An incident-response copilot stays open through outages that last all night. Its home-made code deletes old log discussions from the history and rewrites the function list as the incident escalates. On Claude Fable 5.2, requests that follow either step fail with 400 errors.

The cause is the prefix check, which tests whether the `system` prompt, `tools`, or an earlier message changed before a thinking block. It requires an append-only history. Two beta features help the copilot keep one:

* **Compaction on demand** replaces the deletion code. With the `compact-2026-09-04` beta header, the developer chooses when older turns are replaced with a summary.
* **Mid-conversation tool changes** replace the rewriting. Tools are added or removed in a `role: "system"` message instead of by editing `tools`.

Model and platform availability is set per feature, so the developer confirms each one for the copilot's platform.